A school district's technology director wants to switch Claude add-ons off over the weekend and back on Monday. He treats it as harmless, though several curriculum designers have spent weeks tweaking the copies on their laptops.

Those tweaks are at risk. When a Claude Team or Enterprise organization turns plugins and skills off under **Policy** in **Organization settings**, Claude Desktop may remove the synced plugins and skills it saved on members' computers, together with any changes members made to them. Removal can reach plugins the organization installs by default or requires, and also plugins members installed or uploaded to their own accounts.

Turning the switch back on makes those plugins and skills download again, but the members' changes don't come back. The director should tell the designers about this before he touches the switch, so the loss doesn't surprise them.